**Migrating a stateless chat loop to message threads without the SDK helper**

An existing Python chat loop that uploads its whole conversation on every turn can adopt message threads, a beta Claude Messages API feature that lets later requests send only new messages. The steps below use the ordinary `client.beta.messages.create` method.

**Step 1: keep the old request.** A call with `system` and `history + new_messages`, carrying neither `thread` nor the thread beta, becomes the fallback. It runs on every turn of any conversation that turns out to be unable to use a thread.

**Step 2: add state.** The `history` list stays, because your code is responsible for replaying the conversation, meaning resending all of it in a new thread. Three variables join it:

```python
previous_id = None  # id of the last response
replayed = False    # the last reply came from a replay
threaded = True     # False once this conversation can't use a thread
```

**Step 3: add the create request.** It serves the first turn and every replay:

```python
reply = client.beta.messages.create(
    model="claude-opus-5-6", max_tokens=16000, cache_control={"type": "ephemeral"},
    system=SYSTEM,
    messages=history + new_messages,
    thread={"type": "create"},
    betas=["message-threads-2026-08-12"],
)
```

**Step 4: mark every threaded request.** Later turns send `thread={"type": "continue", "previous_message_id": previous_id}` with only the new messages and without `system` or `tools`. The beta name goes in `betas` on those requests too. A cURL version of the loop sends it in the `anthropic-beta` header.

**Step 5: move the bookkeeping.** If the old loop appended the user's message before calling the API, change the order. Once a request has succeeded without a refusal, extend `history` with the new messages, append `{"role": "assistant", "content": reply.content}`, and set `previous_id` to `reply.id`.